**Q: My understanding is that the ic-memo skill from Anthropic's financial-services repository collects information first, then lays out the memo, then deals with the file format. Have I got the order right?**

Yes, that is the sequence. The ic-memo skill in anthropics/financial-services, which drafts investment committee memos for private equity deals, defines a workflow of three steps. Step 1 is "Gather Inputs", where the deal materials come from the user or from earlier analysis in the session. Step 2 is "Draft Memo Structure", which follows a standard nine-section format from Executive Summary through Recommendation. Step 3 is "Output Format", where the default is a Word document and Markdown is the alternative.